# The `refuse` mode for Claude Desktop SSH remote sessions

Claude Desktop's Code sessions over SSH run Claude Code on the remote machine, so the sandbox from an organization's policy depends on that machine. The setting `sshHostSandboxUnavailable` has two modes for a host where the sandbox can't start. Under `warn`, which is also the behavior when the key is unset, the session goes ahead with a warning and shell commands can run unsandboxed. Under `refuse`, the session is stopped.

The enforcement happens on the host. Every time Claude Code starts for a session, it checks the sandbox and exits if the sandbox isn't available, and the user sees the card "A required sandbox isn't available". Because the check is tied to starts, a session that is already running carries on until its next start. Resuming a session counts as a start, and so do a scheduled run and a side chat.

Windows hosts are a direct consequence of this check. Claude Code reports no sandbox on Windows, so under `refuse` sessions don't start there, apart from the cases where sessions still run under `refuse`.

One such case is a configuration that asks for no sandbox in the first place. That happens when `allowedEgressHosts` contains `*` and `allowedWorkspaceFolders` is unset. On a device whose only configuration is the local configuration file, leaving `allowedEgressHosts` unset doesn't turn on the sandbox by itself either. Changing either key so that a sandbox is requested deserves care, because both reach well beyond SSH, so an administrator should read their entries before editing them.